**Q: I reconnected to a Claude Managed Agents session from Ruby, skipped all the old events as duplicates, and now nothing happens. What did I overlook?**

Check for a tool call that paused before you reconnected. Paused calls still need a `user.tool_confirmation`, and a newly opened stream delivers only later events. Go through the history from `client.beta.sessions.events.list(session.id).auto_paging_each` and find tool-use events whose `evaluated_permission` is `:ask` and that have neither a confirmation nor a result. Answer each one, shown here as `past`:

```ruby
client.beta.sessions.events.send_(
  session.id,
  events: [{
    type: "user.tool_confirmation",
    tool_use_id: past.id,
    result: "deny"
  }]
)
```

Use `"allow"` when a person or your own rule approves the call, and `"deny"` when nobody is watching. Calls that pause on the live stream after reconnection need the same reply.